**Making an SDK agent always follow project conventions**

To have an agent built with the Claude Agent SDK respect your project's conventions in every session, without repeating them in each prompt, write them in a CLAUDE.md file. The SDK reads that file on its own once the project setting source is included. Python spells the option `setting_sources`, and TypeScript spells it `settingSources`. Skills behave differently, since their full content loads only on demand.

```python
options = ClaudeAgentOptions(setting_sources=["project"])
```